**Appending `response.content` to `messages`**

`messages.append({"role": "assistant", "content": response.content})` records Claude's reply in the message history. The Python tool use loop in the Claude Cookbook recipe "Tool search with embeddings" (November 24, 2025) runs this line right after `messages.create` returns and before it looks at the stop reason. As a result, the next request carries the full conversation, including any tool calls Claude made.

```python
messages = [{"role": "user", "content": user_message}]

# inside the loop, after each messages.create call
messages.append({"role": "assistant", "content": response.content})
```